Ten seconds is the time limit on each probe Claude Code makes when, during first-run setup, it tests that `api.anthropic.com` and `platform.claude.com` are reachable. Those probes follow whatever proxy settings apply to ordinary API requests. So that you can tell which setting routed a failed probe, the `Unable to connect to Anthropic services` message identifies the variable that configured the proxy, such as `HTTPS_PROXY`.